UserPromptSubmit, Stop and Notification are among the most common hook events in Claude Code, an event being the lifecycle point that triggers a hook's command. UserPromptSubmit runs when you submit a prompt, before Claude processes it. Stop runs when Claude finishes responding. Notification runs when Claude sends a notification. These are only some of the available events, as Claude Code supports many more.